**Q: Do I install the Claude Code Telegram plugin by typing the install command at my regular shell prompt?**

No. The install command is a Claude Code command, so it is typed inside a running session. Run `claude` first to start one, and then enter:

```
/plugin install telegram@claude-plugins-official
```

Here `telegram` is the plugin and `claude-plugins-official` is the marketplace for Claude Code that it comes from. Installing is the second step of the plugin's quick setup, after creating a bot with @BotFather. The bot won't connect yet at this point: you still have to give the plugin's MCP server the bot token and relaunch Claude Code with the `--channels` flag.